**Q: I'm pretty new to this, and my Zoom Contact Center widget just never shows up on our site. A coworker guessed that our security headers might be blocking it. Could she be right?**

A: Yes, her guess matches the documented cause. The Zoom plugin, a partner-built Claude plugin in Anthropic's knowledge-work-plugins repository, has a Contact Center web troubleshooting guide that covers a widget that does not load. It names the cause as a Content Security Policy (CSP) or a domain allow-list blocking script or network access. The guide's fix has two parts: update the CSP headers, and update the domain allow list entries in the Marketplace. Since either one can be the blocker, look at the Marketplace allow list as well as the headers your coworker mentioned.